A prototype that writes hiking-trail descriptions began as a script on one laptop. It is now headed for production servers that already run under AWS roles, and the developer worries that proving identity differently will mean rebuilding every request.

Claude Platform on AWS supports two authentication methods, and both use the same base URL and request format.

The primary method is AWS IAM with Signature Version 4 (SigV4) request signing, in which requests are signed with AWS credentials. It is the enterprise-native path and integrates with existing AWS IAM policies, roles and auditing, which matches the production servers.

The second method is API key authentication, meant for simpler integration paths such as local development and scripts. It suits the laptop prototype.

The trail app can keep an API key while experimenting and adopt SigV4 at deployment. The credential changes, while the URL and the request shape stay as they are.